An organization that needs to read Anthropic's notices, look at a message Anthropic flagged for its review, or send a conclusion on a review case does so through endpoints on the Claude Platform. These tasks map to three resources, named review notices, review items and review cases. All three are reached under `/v1/compliance/review/`, the review portion of the Compliance API, which is in beta and is documented at platform.claude.com.